Thirty queries daily is the average client usage that Anthropic's customer case study reports for the investment analysis platform made by BlueFlame AI. The platform is built with Claude on the Claude Platform, and its clients are small investment teams that use it to analyze large document sets without relying on in-house technical expertise.